**Decision Guide: Headers, Fallbacks and Citations in the product-legal Plugin**

Three circumstances change what the product-legal plugin, from Anthropic's claude-for-legal repository, produces. The first two are recorded in the practice profile that its cold-start-interview skill writes.

**1. What is your role?** The profile holds one of three values: Lawyer / legal professional, Non-lawyer with attorney access, or Non-lawyer without attorney access. Non-lawyers also get an attorney contact entry. The role selects the work-product header placed on launch review memos, feature risk assessments, marketing-claims analyses and triage replies.

- A lawyer or legal professional gets `PRIVILEGED & CONFIDENTIAL — ATTORNEY WORK PRODUCT — PREPARED AT THE DIRECTION OF COUNSEL`.
- A non-lawyer gets `RESEARCH NOTES — NOT LEGAL ADVICE — REVIEW WITH A LICENSED ATTORNEY BEFORE ACTING`.

If the deliverable faces outward, such as a public FAQ, a customer-facing letter or a marketing-side communication, toggle the header off. Confirm the correct marking for your jurisdiction and matter before distributing anything.

**2. Which integrations are missing?** Each of the three has a fallback.

- With no launch tracker (Jira, Linear or Asana), you paste or link product requirements documents (PRDs) for each review.
- With no document storage (Drive or SharePoint), review memos are saved locally and you pull the seed documents, your past launch reviews, by hand.
- With no Slack, triage replies are delivered inline rather than posted.

**3. Is a research tool connected?** The skill has Claude recommend connecting one before your first launch review. Without it, every citation is flagged as unverified. With it, citations are verified against a current database. Cowork users add the connector under Settings → Connectors, while Claude Code users authorize it when a skill prompts them.